Where a draft or review gets written, and what it contains, is chosen in the commercial-legal plugin (anthropics/claude-for-legal) by the substantive skill that produces it. That skill is only told which matter folder is currently active. Whether files from several matters may be read depends on the `Cross-matter context:` flag, which is followed as set, with no assessment of whether the setting is appropriate. The component that reports the active folder and obeys the flag, without auto-routing outputs, is the matter-workspace skill.